Messages API requests to `claude-fable-5-2` (Claude Fable 5.2) and `claude-mythos-5-2` (Claude Mythos 5.2) follow one set of rules, and each of these settings gets a 400 error:

```text
thinking: {type: "disabled"}
thinking: {type: "enabled", budget_tokens: N}
tool choice {type: "any"}
tool choice {type: "tool", name: "..."}
```

The second line is manual extended thinking, and the last two force a tool call. A prefilled assistant message, where the request writes the start of the reply, is rejected the same way. Certain values of `temperature`, `top_p`, and `top_k` also produce a 400 error, so leave those three parameters out.